**Q: Our exec sponsor wants a diligence update. What would the leadership version from the deal-team-summary skill actually contain?**

The exec-tier template in the deal-team-summary skill, part of Anthropic's corporate-legal plugin in anthropics/claude-for-legal, includes a status line reading On track, Issues identified or Material findings, and a coverage line with the percentage of the VDR (virtual data room) reviewed.

Material findings come next, capped at 3-5 and given one paragraph each: what it is, why it matters to the deal, and what is being done about it. A "Decisions needed" checklist names each specific decision, such as a price adjustment, indemnity ask or walk-away trigger, along with who decides and by when. The last section, "Since last brief", covers new findings, resolved findings and coverage progress.